**Q: I gave Claude a search tool and left the decision to it. What should my system prompt say so it searches only when it needs to?**

With `tool_choice={"type": "auto"}`, Claude decides whether to call the tool, and the system prompt guides that decision. The Claude Cookbook "Tool choice" notebook, written in Python for Claude Haiku 5.5 with a mock `web_search` tool, uses this prompt:

```python
from datetime import date

system_prompt = f"""
Answer as many questions as you can using your existing knowledge.
Only search the web for queries that you can not confidently answer.
Today's date is {date.today().strftime("%B %d %Y")}
If you think a user's question involves something in the future that hasn't happened yet, use the search tool.
"""
```

It prefers existing knowledge, limits searches to queries Claude cannot answer confidently, supplies today's date, and calls for a search on seemingly future events.